**How big does a cost-optimization eval need to be?**

Catching regressions while lowering the cost of a Claude API agent takes only a handful of test tasks. They should be representative of the real work, and each needs a known-good answer to score against. Nothing more elaborate is required to start. As a concrete size, the Claude Cookbook cost optimization guide of August 9, 2026 scores its claims-adjudication agent on ten insurance claims whose correct verdicts were labeled by humans.